**Deployment `budget`: reading the object**

The `budget` field of a Claude Managed Agents (beta) deployment sets a hard spend cap for each session that the deployment starts. It is accepted when the deployment is created and when it is updated:

```json
{
  "budget": {
    "type": "limit",
    "max_list_cost": { "amount": "2000", "currency": "USD" }
  }
}
```

`amount` is in US cents, so `"2000"` means $20. The platform copies that cap onto every session individually. It bounds each run on its own and places no limit on the deployment's cumulative spend.